Larger teams, several agentic deployments, and environments in which one compromise has meaningful business impact call for more depth than minimum viable security controls give. Anthropic's answer for these conditions, in "Zero Trust for AI Agents," is the Enterprise tier, which deepens the controls of the Foundation tier beneath it. Anthropic describes Enterprise as standard enterprise practice and as the maturity level that most organizations with significant deployments should target.